Suppose a developer has a remote MCP server and wants to reach it straight from Claude's Messages API. The Claude Platform feature built for that direct connection is named the MCP connector. It was introduced as a beta on May 22, 2025, alongside the beta launches of the Files API and the code execution tool.